**I noticed a "Verified" badge on the ClickHouse Best Practices plugin in Claude's marketplace. Am I right that it refers to who the developer is?**

Yes. Verified is the developer tier shown on the ClickHouse Best Practices listing, and the marketplace explains the label this way: "Verified plugins come from developers whose identity Anthropic has verified." The statement is about the identity of whoever made the plugin, and Anthropic is the party that checked it. For ClickHouse Best Practices, the plugin described as 28 rules for ClickHouse schema design, query optimization and data ingestion, the badge therefore tells you that Anthropic has confirmed who the developer is.